# Decision guide: is the workshop agent broken or behaving as expected?

Several symptoms in Anthropic's Agent SDK workshop, which runs Python agents on the Claude Agent SDK, look like failures but are not. Start with `./workshop check`, which catches most common problems automatically, then match what you see.

| Symptom | Verdict | Action |
|---|---|---|
| The first request takes a few seconds | Normal warm-up | Wait, because later requests are faster. |
| Stage 2 runs slowly with sub-agents | Expected | Allow an extra 5–10 seconds for two sub-agents. |
| The console repeats failed tool calls | Configuration bug | Fix the name in `allowed_tools`. |
| "No news found for 'Apple'" | Limit of the mock data | Ask about a fictional company. |
| Literals such as `\033[96m` appear | Display problem | Set `NO_COLOR=1`. |

**Slowness.** A sub-agent is an agent that the main one delegates to, and each spawn is its own API round-trip. If the delay has no such explanation, rule out the network:

```bash
curl https://api.anthropic.com/
```

**Loops.** When an `allowed_tools` entry has a spelling error or the wrong server prefix, the agent may keep retrying the call and appear to hang.

**Missing data.** The mock tools know nothing about real companies. Messages like "No customer data available" list what is known, so the agent usually corrects itself. The guided demo covers Tinplate Merchant Systems, Bucklefern Commerce Holdings and Ironvane Freight Systems, while each breakout stores its own records in `data/*.json`.

**Garbled text.** Raw escape codes mean that the terminal lacks ANSI color support or that output is piped to a file:

```bash
NO_COLOR=1 ./workshop demo
```